A managing director receives a populated deck an hour before a client meeting and wants to know whether he can forward it unopened. The note that comes with the file answers him. The pitch-deck skill in Anthropic's anthropics/financial-services repository, which fills investment banking templates with source data, requires Claude to include this statement whenever it delivers output:

> "This file was validated using LibreOffice. Please review in Microsoft PowerPoint before distribution, as rendering differences may exist."

The requirement exists because the skill checks slides with LibreOffice, which it says does not render PowerPoint files accurately. That check cannot catch font substitution, subtle alignment shifts or gradient problems. The skill lists the statement as a required action and says to include it always, so it accompanies even a deck that passed every check. The director should have the file reviewed in Microsoft PowerPoint before it goes out.